For auth and signature concepts that apply to the Zoom Meeting SDK across platforms, the meeting-sdk skill of the partner-built Zoom plugin in anthropics/knowledge-work-plugins points to `authorization.md` and `signature-playbook.md`. A developer who needs the Android counterpart of the iOS Meeting SDK pointers is sent to `android.md` instead. All three are named as next steps at the end of the iOS page, `references/ios.md`.